**Admin API key and archiving a service account**

*I assumed my Admin API key covers everything under `/v1/organizations`. I'm about to script archiving a service account with it. That should work, right?*

No, not for this call. The Claude API's beta Archive Service Account endpoint, `POST /v1/organizations/service_accounts/{service_account_id}/archive`, does not accept Admin API keys. It requires an OAuth access token that carries the `org:admin` scope. Get that token by running `ant auth login --scope org:admin` or through a workload identity federation rule, then send it as a Bearer token in the `Authorization` header of your archive request.